**Eight tools for grocery shopping in Claude**

Eight tools are listed for one grocery shopping plugin in the Claude marketplace. Two have names that refer to stores: `search_store` and `set_store`. Another two refer to pickup or delivery: `set_pickup_mode` and `auto_select_delivery_location`. Products appear in the names `search_products` and `search_multiple_products`, while the remaining pair is `get_user_info` and `add_to_cart`. The plugin that provides this set of tools to Claude is Carrefour.